A freelancer is building an alert bot for a ski-rental brand, one of several organizations under a parent organization on Claude Platform. The brand's developer plans to hand over the key used for fetching Anthropic's cases. He assumes it does nothing else, and he hopes it will also surface the sister brands' cases.

Both assumptions are wrong. The Safety Cases API (beta, part of the Compliance API) uses a Console Admin API key, and that key still does everything else a Console Admin API key does, such as managing workspaces. Whoever holds it has those powers too, along with the ability to respond to a Safety Case. Limit who can create and hold such keys.

Its reach over Safety Cases, however, stops at its own organization, even under a parent organization. The ski-rental key returns only the ski-rental brand's Safety Cases.